`created_at` on a Claude Platform Access Transparency event gives the time Anthropic recorded it, and the event usually appears on the Compliance API Activity Feed shortly after that, though it can lag by up to 2 business days. The companion field `accessed_at` refers to the underlying action. On an `anthropic_access` event it is the time of the human access, and on a `cmek_preserve` event it is the time the content was preserved. In this excerpt from an access event, recording followed the view by about three seconds:

```json
{
  "type": "anthropic_access",
  "created_at": "2026-06-08T17:12:09.812446Z",
  "accessed_at": "2026-06-08T17:12:06.478035Z"
}
```